A junior developer with a standard seat on his startup's Team plan opens Claude on November 10, 2026, expecting the new model, and finds his chat still set to his usual one. Nothing is broken.

During the Claude Fable 5.2 launch week (November 9 through November 16, 2026 at 11:59 pm PT), Pro plans and standard Team seats have Fable models included for up to 50% of their weekly usage limits, but the default model doesn't change. He has to select Fable 5.2, Fable 5.1, or Fable 5 from the model picker.

Fable models use up usage limits faster than other Claude models, so he should keep an eye on Settings > Usage. If his Fable usage runs out before the week is over, he can use his Fable limit reset, which restores usage spent on Fable models, provided he met the billing cutoff for receiving one.